Could any Anthropic identity, or a stranger who learns a role's name, get into the bucket? The infrastructure lead of a meal-kit company raises this before letting her Claude ordering assistant go live.

With customer-owned storage on Amazon S3, part of Enterprise Frontier Safeguards (EFS, in beta) on Claude Platform, every one of the seven IAM roles sets several conditions on its caller:

- The caller is a role in Anthropic's AWS account `804820989669`.
- Its name starts with `anthropic-storage-broker-`. For the `review` role, the prefix is `anthropic-review-broker-` instead.
- It is in Anthropic's AWS organization.
- It presents the customer's external ID.
- It presents a source identity from that role's permitted set.

To read each role's full policy, she opens the setup file, which comes from the **Create in AWS** step of the **Connect storage** dialog in the Claude Console.